**Q: New to Claude Code here. A line saying "Advising" appeared and then changed. What does it mean, and can I read what the other model said?**

That line tracks a call to the advisor, a deprecated feature in which Claude consults a second model. During the call, the transcript shows `Advising` with the advisor model's name. Once the result returns, the line reports one of three outcomes:

- **Reviewed**: the advisor has reviewed the conversation. If its guidance is readable, `Ctrl+O` shows it.
- **Declined**: the text is `Advisor declined to advise on this request`. `Ctrl+O` shows the reason, provided the advisor gave one.
- **Unavailable**: the call failed, and the text is `Advisor unavailable (<error_code>)`, with the code that the call returned in place of `<error_code>`.